**Test plan: a parser for Claude Rate Limits API responses**

This plan covers a module that consumes both read endpoints of Claude Platform's Rate Limits API: `/v1/organizations/rate_limits` and `/v1/organizations/workspaces/{workspace_id}/rate_limits`.

| # | Fixture | Expected behavior |
|---|---|---|
| 1 | An entry with `id` and `"type": "rate_limit"` | It is parsed as an organization entry. |
| 2 | An entry with `workspace_id`, `rate_limit_id` and `"type": "workspace_rate_limit"` | It is parsed as a workspace entry. |
| 3 | Either kind, inside `data` next to `next_page` | Shared code reads `group`, `models` and `limits`. |
| 4 | A `model_group` entry | `requests_per_minute`, `input_tokens_per_minute` and `output_tokens_per_minute` are stored. |
| 5 | The `batch` entry, with `"models": null` | The sole limiter `enqueued_batch_requests` is stored without error. |
| 6 | A default workspace response | Every limiter has `type`, `value`, `org_limit` and `source` equal to `{"type": "workspace"}`. |
| 7 | A workspace group lacking one limiter type | That limiter resolves to the organization's value. |
| 8 | A group absent from the workspace's `data` | The organization's limits apply, and the group is never marked unlimited. |

Cases 7 and 8 matter because the default workspace response contains overrides only, so each gap stands for inheritance from the organization.

Finish with a live smoke test in the Python SDK, with an Admin API key in `ANTHROPIC_API_KEY`. It prints each group type, adds model names only when they exist, and lists each limiter. The loop fetches later pages as needed.

```python
import anthropic

client = anthropic.Anthropic()

for entry in client.organization.rate_limits.list():
    models = f" ({', '.join(entry.models)})" if entry.models else ""
    print(f"{entry.group.type}{models}")
    for limit in entry.limits:
        print(f"  {limit.type}: {limit.value}")
```